**Finding the ID of a Jira custom field**

Setting a custom field on a Jira Cloud issue means knowing its identifier, which takes the form `customfield_NNNNN`. The jira-api skill in Anthropic's claude-tag-plugins repository gives two ways to look it up. To search, pass `query`, restrict `type` to `custom` (the alternative value is `system`), optionally sort with `orderBy`, and send these to `GET /rest/api/3/field/search`. To see the whole catalog of system and custom fields with their `id`, `key`, `name` and `schema`, call `GET /rest/api/3/field`.